**Claude's client support as a planning input**

Claude's client is the side that connects to an MCP server and calls its tools. What that client supports should shape the plan for a real MCP server for Claude. The areas to plan around include authentication, result size limits, and timeouts. A developer moving on from a minimal example, such as a single-tool `roll_dice` server on `localhost`, should check these when designing the server for their own product's tools.